**Subgraph serialization for querying a knowledge graph with Claude**

Subgraph serialization is how the Claude Cookbook guide "Knowledge graph construction with Claude" queries its graph. A relevant part of the NetworkX graph is written out as subject–predicate–object triples, and that text goes into a prompt for `claude-sonnet-5-5` to reason over. As a baseline, the Python notebook asks the same question with no graph context first. Its helper `serialize_subgraph` produces the triples, and `ask` sends the question with or without them.

```python
subgraph = serialize_subgraph(center, hops=2)
question = "Which locations are connected to people who were part of Apollo 11, and how?"
print(ask(question))            # no graph context
print(ask(question, subgraph))  # with graph context
```